An in-house lawyer, Tom, has just installed a legal plugin in his terminal. He types its first command straight away and gets "Command not found".

Tom skipped the restart. In Claude Code, a plugin from Anthropic's Claude for Legal collection (repository anthropics/claude-for-legal) is installed with `/plugin install <plugin>@claude-for-legal`, for example:

```
/plugin install privacy-legal@claude-for-legal
```

After that command, Claude Code must be closed and reopened. The repository's QUICKSTART.md says of this step that it "is not optional — the plugin isn't live until you restart." Its troubleshooting list traces a "Command not found" message after installation to the same omission. Tom closes Claude Code, opens it again, and can then continue to the plugin's setup interview.